`read_console` and `read_network`, two optional members of the Claude API's browser use tool (`browser_toolset_20260801`), serve as diagnostic tools for webpages that misbehave. With them Claude can look for a script error behind an unresponsive button or a failed request behind a spinner, and it can do so without capturing screenshot after screenshot. `read_console` supplies the tab's console entries, and `read_network` supplies its network requests. Both are off by default; enable them in `configs` only when your executor, the code running the browser calls, implements them and the task needs them.